A successful response after changing models or prompts says little about whether earlier reasoning survived. The summary block from Claude API on-demand compaction (beta `compact-2026-09-04`) travels freely: it needs only a model that supports the beta, and `system` and `tools` may differ. Thinking in the turns kept after that `compaction` block is stricter. It requires the same `system` and `tools` as the compaction request (apart from an unreferenced `defer_loading: true` tool), a model able to read it, and no intervening compaction request on a model without preserved thinking.